**Welcome note to a new engineer: the default tool setup for Claude Managed Agents**

Hi Tomasz,

Before you build your first agent on Claude Managed Agents, here is the tool entry to begin from. It follows the recommended setup for `agent_toolset_20260401`, the prebuilt toolset: permission policy `auto`, both web tools disabled.

```json
{
  "tools": [
    {
      "type": "agent_toolset_20260401",
      "default_config": { "enabled": true, "permission_policy": { "type": "auto" } },
      "configs": [
        { "name": "web_fetch", "enabled": false },
        { "name": "web_search", "enabled": false }
      ]
    }
  ]
}
```

`default_config` applies to every tool in the set, and `configs` overrides individual tools by name. You may be tempted to shorten all this to `{ "type": "agent_toolset_20260401" }`. That shorter entry behaves differently: it enables all eight built-in tools, so your agent would get `web_fetch` and `web_search` without your having asked for them.

Turn a web tool on only when the job calls for it, and decide for each one separately. If the agent has to discover pages, set `enabled: true` on `web_search`. If it has to read the content at a URL, set it on `web_fetch`. An agent that is handed its links in the task can have `web_fetch` alone.

You will probably wonder about the digits in the name. They are a version. The toolset is static, and changes to the underlying tools come out as a new toolset version instead of modifying this one, so you always know exactly what `agent_toolset_20260401` contains.

Priya